In the Claude Code slash command prompt "Deploy $1 to $2 using version $3", the positional arguments are an app, an environment and a version, so the hint shown to users lists them in that same order. Names should describe the value instead of reading `arg1` or `arg2`, each one wrapped in `[]`, with the whole kept concise. Whether an argument is optional or required belongs in the description. The plugin-dev frontmatter reference gives this advice for the `argument-hint` field.

```yaml
argument-hint: [app-name] [environment] [version]
```